**Q: Claude Academy enrollment data: is that part of the analytics permission? And is it anonymous?**

No on both counts. Claude Academy enrollments are read through the Admin API, and they have their own scope on an Enterprise Admin API key, `read:academy`. The `read:analytics` scope is for reports from the Claude Enterprise Analytics API and the Usage and Cost Analytics API.

The enrollment data identifies people: a key with `read:academy` reads members' email addresses along with the enrollments, so anyone using that key sees them. Only the primary owner can select this scope, because organization owners are limited to Compliance API scopes.